**Q: I keep adding rules to my Agent Skill, but the eval pass rate has stopped moving. More rules can only help, so what else should I add?**

Try taking some away. Fewer, better instructions often outperform exhaustive rules, so an Agent Skill should be kept lean. A pass rate that plateaus while rules pile up suggests that the skill may be over-constrained. Remove instructions, rerun your evals, and see whether the results hold or improve. The execution transcripts, which log everything the model did during each run, help you choose what to cut: if they show wasted work, such as unnecessary validation or unneeded intermediate outputs, remove the instructions that cause it.